For a remote choir rehearsal tool on Windows, Hannah wants a row of small tiles, each fixed on one particular singer.

The Zoom Meeting SDK for Windows calls such a tile a normal element. It is created from the video container with `VideoRenderElement_NORMAL` and cast to `INormalVideoRenderElement*`. In the Custom UI Video Rendering example of the Zoom plugin, found in Anthropic's knowledge-work-plugins repository, the element is then tied to a user, set to 360p, shown, and placed in a gallery strip:

```cpp
IVideoRenderElement* pNormElement = nullptr;
err = pVideoContainer->CreateVideoElement(&pNormElement, VideoRenderElement_NORMAL);

INormalVideoRenderElement* pNormal =
    dynamic_cast<INormalVideoRenderElement*>(pNormElement);

pNormal->Subscribe(userId);
pNormal->SetResolution(VideoRenderResolution_360p);
pNormal->Show();

int elemWidth = windowWidth / galleryCount;
RECT r = { i * elemWidth, galleryTop, (i+1) * elemWidth, windowHeight };
pNormal->SetPos(r);
```

`Subscribe(userId)` picks the participant, so Hannah repeats this block once per singer, with `i` as the tile's position in the row.